**Editing a self-hosted runner's `--base-dir`**

The `--base-dir` folder of a Claude Code self-hosted runner got new editing rules on macOS and Linux in version 2.1.345 (December 10, 2026). The change was marked breaking. Other sandboxed sessions could edit the folder in one of two ways: by starting in it, or by allowing it in user or managed settings.